A nightly agent is sometimes needed at noon. In Claude Managed Agents (beta), a scheduled deployment normally creates a session only when its cron schedule fires, but a developer can ask for a run on demand. That run begins right away and has `trigger_context.type: "manual"`, which identifies it as triggered by hand. The request for it is `POST /v1/deployments/{deployment_id}/run`, using the deployment's `depl_` ID, and the operation's name is RunDeployment.